# Conversation at a whiteboard: Claude Haiku 5.5 triage, Claude Fable escalation

*Two engineers plan a Messages API support bot. Thinking blocks are the reasoning Claude returns and code sends back; preserved thinking decides which ones a model can use.*

**Ines:** Claude Haiku 5.5 triages, Claude Sonnet 5.5 handles ordinary tickets, and hard ones go to Claude Fable 5.1. Does the reasoning carry through?

**Tomas:** The first hop does, since Sonnet 5.5 reads Haiku 5.5's blocks. The second doesn't. Fable 5.1 and Mythos 5.1 can't read Sonnet 5.5 or Haiku 5.5, nor Fable 5.2, Mythos 5.2, Opus 5.6 or Sonnet 5.6.

**Ines:** What do they read?

**Tomas:** Fable and Mythos 5.1 and 5, Opus 5.5 and Opus 5, plus the group every Claude model reads: Opus 4.8, Sonnet 5, Haiku 4.5 and earlier Opus, Sonnet and Haiku models.

**Ines:** And if hard tickets go to Claude Fable 5.2?

**Tomas:** Then both hops keep the reasoning. Fable 5.2 and Mythos 5.2 read Sonnet 5.5 and Haiku 5.5, along with Fable and Mythos 5.2, 5.1 and 5, Opus 5.5 and Opus 5. Opus 5.6 and Sonnet 5.6 blocks are unreadable to them, so replacing Sonnet 5.5 with Sonnet 5.6 would lose the middle tier's reasoning.

**Ines:** After the escalation, a ticket drops back down for the closing reply.

**Tomas:** Without Fable's thinking. Among Opus 5 and the Fable, Mythos, 5.5 and 5.6 models, Sonnet 5.5 reads just itself and Haiku 5.5, and Haiku 5.5 reads just itself.

**Ines:** So we strip those blocks first?

**Tomas:** Leave them in. The API drops an unusable block for that request, with no error and no charge.